Billing for thinking on the Claude API has two parts. At generation, thinking tokens are charged as output tokens, and that charge happens one time. The second part applies only on models that keep previous thinking blocks, such as Claude Opus 4.5 and Claude Haiku 5.5: the kept blocks become part of later requests' input and are billed as input tokens, like the rest of the conversation history.